Claude's Gmail connector gives Claude access to the mailbox of a connected Google account. It searches and reads emails from natural language queries, drafts messages, and sends, replies to, and forwards them. It also manages labels and threads and lists saved drafts. By default, outside Auto mode, Claude asks for approval before each send, reply, or forward. The connector reads email metadata, including attachment metadata, but it does not access the content of attachments.